A worker classification test may come with exceptions, for instance for business-to-business (B2B) contracting relationships, professional services, construction or referral agencies. Looking for such carve-outs is one of the research tasks assigned to Claude once intake has identified the jurisdictions and legal purposes of a proposed engagement. The task appears in Step 2 of the worker-classification skill, which belongs to the employment-legal plugin in Anthropic's claude-for-legal repository.